To see what a Topaz upscale to 4K will cost in QuickDesign, the QuickDesign skill in the claude-plugins-community repository uses this command:

```bash
quickdesign cost topaz-video-upscale -d 24 -r 4k
```

Appending `--fps60` to that line returns the 60fps price instead. When the goal is the live details of the model rather than a price, the skill lists the video models and filters the JSON output by slug with `jq`, selecting `topaz-video-upscale`:

```bash
quickdesign video models | jq '.data[] | select(.slug=="topaz-video-upscale")'
```